`[]anthropic.BetaSessionNewParamsResourceUnion` is the Go SDK slice type for the `Resources` of a new Claude Managed Agents session, and it can hold several GitHub repositories. Each repository gets one `OfGitHubRepository` entry with its own `URL`, `MountPath` and `AuthorizationToken`. The finished slice is passed to `client.Beta.Sessions.New` inside `anthropic.BetaSessionNewParams`.

```go
resources := []anthropic.BetaSessionNewParamsResourceUnion{
    {OfGitHubRepository: &anthropic.BetaManagedAgentsGitHubRepositoryResourceParams{
        URL:                "https://github.com/org/frontend",
        MountPath:          anthropic.String("/workspace/frontend"),
        AuthorizationToken: "ghp_your_github_token",
    }},
    {OfGitHubRepository: &anthropic.BetaManagedAgentsGitHubRepositoryResourceParams{
        URL:                "https://github.com/org/backend",
        MountPath:          anthropic.String("/workspace/backend"),
        AuthorizationToken: "ghp_your_github_token",
    }},
}
```